**Code review: Ingress annotations for Claude apps gateway on EKS**

Context: this change deploys Claude apps gateway, the private endpoint that carries Claude Code traffic to Amazon Bedrock, on Amazon EKS. It is adapted from Anthropic's AWS example, which is not a supported production deployment. The AWS Load Balancer Controller reads the Ingress and provisions an internal Application Load Balancer (ALB).

Submitted annotations:

```yaml
alb.ingress.kubernetes.io/scheme: internal
alb.ingress.kubernetes.io/target-type: ip
alb.ingress.kubernetes.io/certificate-arn: <your-acm-certificate-arn>
```

These three are correct. Four are missing.

**Address type.** Set `ip-address-type` to `ipv4`. The `/login` command in Claude Code runs a private-network check on the gateway hostname, and it rejects the public-range AAAA records that an internal dual-stack ALB publishes.

**Inbound range.** The frontend security group that the controller manages defaults to `0.0.0.0/0`. Setting `inbound-cidrs` narrows it to the corporate network.

**TLS policy.** With no `ssl-policy`, the listener falls back to a legacy default that accepts TLS 1.0 and 1.1.

**Idle timeout.** Raise it to 3600 seconds, which leaves a margin above the gateway's streaming keepalive.

Requested additions:

```yaml
alb.ingress.kubernetes.io/ip-address-type: ipv4
alb.ingress.kubernetes.io/inbound-cidrs: <your-corporate-cidr>
alb.ingress.kubernetes.io/ssl-policy: ELBSecurityPolicy-TLS13-1-2-2021-06
alb.ingress.kubernetes.io/load-balancer-attributes: idle_timeout.timeout_seconds=3600
```

**The rest of the change.** The Deployment and Service that sit behind this Ingress look right. The pods use `serviceAccountName: gateway`, a ConfigMap supplies `gateway.yaml`, the secrets appear under `/secrets`, and readiness is probed with `GET /readyz`. I will approve once the four annotations are in.